**I assumed requiring SSO for a domain is a single on/off switch. Does the Claude Compliance API just log "SSO on" or "SSO off"?**

It is more granular than that. The activity feed at `GET /v1/compliance/activities` uses `org_domain_sso_enforcement_updated` (object `OrgDomainSSOEnforcementUpdated`) to record that a verified domain's single sign-on requirement changed, and it tracks the requirement per surface. claude.ai and the Console are reported separately, through `claudeai_sso_enforced` and `console_sso_enforced` and their `previous_` counterparts, so one record tells you the state of each surface.

The `domain` field, a string, names the verified domain whose requirement changed. Don't confuse this activity with `org_domain_sso_routing_updated`, which covers the identity provider connections that a domain's users sign in through.